**The one-connection-per-stream limit in Zoom RTMS**

Zoom Realtime Media Streams (RTMS) permits only one connection per stream, according to the zoom-rtms skill in the partner-built Zoom Plugin for Claude. When a new connection is made to a stream, it kicks out the connection that already exists. The skill advises implementations to track active sessions so that they prevent duplicate join attempts. Both points appear in its list of critical gotchas, which it describes as the most common issues.